**Agent Skills package dependencies by platform**

Agent Skills, the instruction-and-script bundles that Claude loads when relevant, run in the code execution environment, and its limits depend on the platform.

| Platform | What a Skill can do |
|---|---|
| claude.ai | Install packages from npm and PyPI, and pull from GitHub repositories |
| Claude API | No network access and no runtime package installation |

A Skill step that installs a package while running is therefore possible on claude.ai but unavailable on the Claude API.